**Why does the outreach-composer skill object to ordinary business words like "leverage" or "touch base"?**

The Slop Test, a reference file of the outreach-composer skill in Anthropic's small-business plugin, lists them as filler, meaning phrases that take up space without carrying meaning, and gives a reason for each group. "Reach out," "circle back" and "touch base" belong to a corporate register that almost no business owner actually uses. "Leverage," "utilize" and "solutions" are cut because nobody says them out loud. "Synergy," "align" and "unlock" are described as instantly recognizable as generated. "Excited to" is also banned, on the grounds that manufactured enthusiasm reads as fake.